**I created a Claude Managed Agents session and forgot to attach the vault with my MCP credentials. Can I add `vault_ids` in an update? And what else is editable after creation?**

You can't add it later. `vault_ids`, the session's references to MCP credentials, is create-only, and an update request that sets it is rejected. It has to be supplied when the session is created.

Here is how an update treats each field:

| Field | On update |
|---|---|
| `title` | Can be overridden |
| `metadata` | Can be overridden |
| `agent.tools` | Session-local value can be overridden |
| `agent.mcp_servers` | Session-local value can be overridden |
| `budget` | Can only be changed or removed |
| `vault_ids` | Request is rejected |

The `budget` field is the session's spend cap, present when one was set at creation.